A research computing administrator at a university connects Claude Code to Google Cloud's Agent Platform and wants staff to sign in from inside the tool. On some lab machines the sign-in is never offered.

He should search those computers' managed settings for four variables: `GOOGLE_APPLICATION_CREDENTIALS`, `GCE_METADATA_HOST`, `GCE_METADATA_IP`, and `METADATA_SERVER_DETECTION` with the value `assume-present`. If **Vertex AI base URL** in the Enterprise Admin Console is empty or holds Google's own service address, any one of them stops Claude Code from using or offering in-app sign-in, and requests are signed with the computer's credentials.

The outcome changes with any other base URL. `METADATA_SERVER_DETECTION` then no longer stops the in-app sign-in. The other three are treated as cloud credentials in the managed settings, and they keep Claude Code from using the console connection at all.